"Session not found" is what a tester at a school-timetabling company sees after opening a link from the build log, and he files a bug saying the agent's run was lost. The run, a Claude Managed Agents session, still exists. The link to its Anthropic Console trace view has `default` in the workspace position, while the session lives in a different workspace.

The Console does not redirect such a link automatically. The quick remedy is the **Search workspaces** button on that same page, which locates the session.

The lasting remedy is in the code that prints the link. In `https://platform.claude.com/workspaces/{workspace}/agents/sessions/{session_id}`, `{workspace}` must be the workspace that the API key belongs to, and `default` is valid only for the organization's Default workspace. Since the session response does not report the workspace, its ID is taken from the Console URL bar or from a configuration value.